Prompts, responses, tool results, a person's plugin's notes and notes the engine makes itself, a Stop hook's feedback among them, enter a Claude Code conversation however the hook chain leaves them. Four other kinds of row are shielded from a person's plugins so they are not blanked or reworded on the way in: notes appended by an organization's plugin, the Skill tool's own rows at the `tool-message` door that carry a skill's body, a compaction's rows at the `compaction` door, and engine-injected rows at the `attachment` and `hook-context` doors. The sec-default mod draws this line at the `session.append` event.